When a spend limit applies to a workspace, that workspace is identified by its tagged ID, delivered as a read-only String. The attribute holding it is `workspace_id`, the sole field of the `workspace` variant, at the schema paths `items.scope.workspace.workspace_id` and `items.source.workspace.workspace_id`. These belong to the data source `anthropic_effective_spend_limits` in the Anthropic Terraform provider, which Anthropic ships as beta pre-release software.